**`<default_to_action>` compared with `<do_not_act_before_instructions>`**

These two sample prompt blocks steer current Claude models, including Claude 4.6 and later models and Claude Haiku 4.5, in opposite directions. `<default_to_action>` goes in the system prompt and has Claude implement changes, infer the most useful action when intent is unclear, and discover missing details with tools instead of guessing. Its opening line reads:

```text
By default, implement changes rather than only suggesting them.
```

`<do_not_act_before_instructions>` keeps Claude to information, research and recommendations until edits are explicitly requested. It begins:

```text
Do not jump into implementation or change files unless clearly instructed to make
changes.
```